Performance on development and coding tasks decided which model would be the default in Agent Mode, the assistant Postman built to automate API workflows. Postman ran an evaluation and picked the model that performed best on that kind of work. As reported in Anthropic's case study on the company, the model that came out on top and became the default choice was Claude Opus 4.6.